Before protected health information (PHI) goes into a Claude API request, three conditions have to hold: the agreement with Anthropic is signed, the organization is HIPAA-enabled, and the feature being called is a supported one. An eligible organization can take care of the first two in the Claude Console, although processing PHI through the Console interface itself is not covered. The agreement is the Business Associate Agreement (BAA), and the arrangement being enabled is HIPAA readiness.